**Spotted what looks like a third-party API key in an agent's output. Would revoking Google Cloud access cover that, or is there more to do?**

There's more. On Claude Models on Google Cloud (Anthropic managed), revoking Google Cloud access doesn't stop a running Claude Managed Agents (beta) session. A key that might be exposed should be rotated at the service that issued it.

Rotation is one of the stop steps. Send `user.interrupt` by itself first. If the agent is scheduled, pause or archive its deployment. Next, rotate the key at its issuer. If workflow runs are open, send a `user.message` asking the agent to stop them, then wait for `idle` before archiving or deleting the session. The interrupt doesn't undo anything the agent already sent.